Running many agents and merging their output can be handed to a program that an agent writes for itself. Claude Managed Agents, which is in beta, calls that program a workflow. Executing it produces what the platform calls a workflow run, with one run corresponding to the execution of one workflow. The capability that allows an agent to author these programs and launch their runs goes by the name dynamic workflows.